`managed-agents-2026-04-01` is the beta header value for workload authorization grants (WAG), which let a Claude Managed Agents agent call an OAuth-protected MCP server as itself:

```
anthropic-beta: managed-agents-2026-04-01
```

WAG is in beta on the Claude API, and an organization applies for access at https://claude.com/form/workload-authorization-grants. The feature isn't eligible for zero data retention (ZDR), with one exception: self-hosted Managed Agents under Legacy ZDR. Sessions are stateful resources, so their transcripts persist until you delete them.